Code intelligence plugins, `claudeMdExcludes`, and `Read` deny rules work well together in Claude Code. The `claudeMdExcludes` setting skips CLAUDE.md instruction files by path or glob pattern, and `Read` deny rules in `permissions.deny` block Claude from opening paths such as vendored or generated code. Both keep irrelevant content out of context. A code intelligence plugin, which connects Claude to a language server, handles the rest: Claude no longer has to read through the remaining code to locate a definition.